A fitness-coaching chat app stores only the visible text of Claude's replies in its history. Its developer has turned on automatic summarizing for long chats and is now writing code to delete old messages by hand after each summary.

Threshold compaction (beta, header `compact-2026-01-12`, enabled with the `compact_20260112` edit in the Messages API) calls for different handling. When the token threshold is reached, the summary comes back in a `compaction` block. The client must append the response, including that block, to its messages for the next request. Saving only the text would lose it. In Python, the full content goes in:

```python
messages.append({"role": "assistant", "content": response.content})
```

The manual deletion code is unnecessary. On the next request, the API automatically drops all content blocks prior to the `compaction` block and continues the conversation from the summary.